"Reduced MCP session initialization overhead", a draft announcement in the anthropics/claude-ai-mcp GitHub repository, labeled its Claude.ai session change with the type Improvement. The change concerned fewer initialization handshakes when connecting to MCP (Model Context Protocol) servers. Under the heading Action Required, the draft stated: "No action required. This is a performance improvement." Its status was given as "Draft - needs comms review".